**Q: I've been comparing versions in my Terraform config and something looks off. I believe a skill's version comes back as a string from the agent data source, while a predefined agent's version is a number. Is that correct?**

That is correct. In the Anthropic Terraform provider's `anthropic_beta_agent` data source, which reads a Claude Managed Agents agent, both skill variants, `skills.anthropic` and `skills.custom`, expose the same two read-only attributes: `skill_id` (String) and `version` (String). Predefined agents, the saved agents listed for example under `multiagent.multiagent_20261001.workflows.enabled.predefined_agents`, have a `version` typed as Number. The attribute name is the same in both places, but the type differs. The provider is in public beta.